**Worked example: customer logos on a pricing page**

A product counsel using the product-legal plugin from Anthropic's anthropics/claude-for-legal repository receives a question about logos and runs the triage skill:

```
/product-legal:is-this-a-problem "Can we use customer logos on the pricing page?"
```

*The target reply.* The `is-this-a-problem` skill asks Claude for a one-minute answer: ✅ Fine, ⚠️ Needs a look or 🛑 Hold, with a single sentence of reasoning. For the last two calls, the next step has to be named as well.

*The trap.* Logo questions appear in the skill's trap table, which lists questions that seem fine on the surface but may have a twist. Logo use is a separate permission from the contract relationship, and it may implicate publicity or endorsement rules along with the customer's own contract terms. The listed catch is: "What does the contract say about publicity? Do we have written permission?"

*How much to ask.* Claude is told to put one catch question before answering and to avoid a checklist. If the response points to a real issue, Claude flags it for research and routes it, without pattern-matching to a legal conclusion from the question alone.

*Where the reply goes.* Suppose the user says the answer will be posted to a company-wide list. The skill's destination check has Claude ask whether that destination is inside the privilege circle, meaning the recipients who can see the advice without waiving its protection. Company-wide lists waive it, as do public channels, counterparties or opposing counsel, vendors and, for work product, clients. Claude therefore flags the problem and offers a privileged version for legal only, a sanitized version for the broader channel, or both. Silently adding a privileged header is what the skill rules out.